**Versioned library IDs in Context7**

A Context7 library ID, the identifier that the Context7 plugin for Claude Code uses for a library, can include a version. Adding the version yields documentation for that specific release. The first line below is the plain ID for Next.js, and the second names a version:

```
/vercel/next.js
/vercel/next.js/v15.1.8
```

The plugin's `resolve-library-id` tool returns the versions that are available, which lets the user pick the one that matches their project.